# Questions about clients and consent in express admin setup

Express admin setup is the recommended way for a customer's administrator to turn on Enterprise Managed Auth (EMA) for a Claude connector. EMA is available on Claude Team and Enterprise plans. The setup relies on the `ema_issuer:manage` scope, which lets Claude set the trusted issuer of identity assertions for one workspace, the customer's tenant in your product.

**Which OAuth clients may receive `ema_issuer:manage`?**
Only Claude's. That means the client you registered for Claude, or the client ID `https://claude.ai/oauth/mcp-oauth-client-metadata`. The `/confidential_client` form of that URL also qualifies if your server lists `private_key_jwt`. Compare both the client ID and the redirect URI in full.

**Can the scope be included by default when Claude authorizes?**
No. Grant it only when the request asks for it.

**How do I get Claude to use the `/confidential_client` form for setup?**
Send a request to `mcp-review@anthropic.com` that includes your issuer URL. Don't cut off the existing client early: the one Claude uses today must keep getting the scope until Anthropic confirms the switch.

**What belongs on the consent screen?**
It needs the name of the workspace, a description of what approving turns on, and a statement that any issuers trusted now will be replaced.

**Who can approve?**
Approval is limited to administrators of the named workspace.

**Where do administrators find instructions for entering an issuer by hand?**
They find them in a setup guide that you publish. It should walk through your product's admin settings, covering how to enter a Claude issuer URL. Put the guide's URL on your connector directory listing, and Claude presents the link while the administrator goes through auto-connect setup.